**Giving Claude a project's style rules as background knowledge**

A team that wants its coding rules applied without anyone typing a command can put them in a Claude Code skill marked `user-invocable: false`, which leaves invocation to Claude alone. The claude-code-setup plugin's skills reference illustrates this with sample content in three groups: naming conventions, code patterns and forbidden practices. The last group reads:

```yaml
## Forbidden
- No `any` types
- No `console.log` in production code
- No synchronous file I/O
```

Claude draws on these rules automatically while writing or reviewing code. The example in anthropics/claude-plugins-official is named `project-conventions`.